**Q: My TypeScript Agent SDK app finds out about a new plugin folder after the session is already running. Do I have to restart the query to load it?**

No restart is needed. Call `reloadPlugins()` on the running query, which is the `Query` object that `query()` returned, and pass the new folders as `addPlugins`. That option takes a list of `SdkPluginConfig` entries, and each entry's `path` has to be absolute. It is meant for folders that weren't listed in the `plugins` option at startup. Claude Code brings in the new folders and reloads the plugins the session already had, all in a single pass.

Two version requirements apply: Agent SDK v0.3.301 or later, and Claude Code v2.1.301 or later.

```typescript
// q is the Query object that query() returned
await q.reloadPlugins({
  addPlugins: [{ type: "local", path: "/opt/my-app/plugins/reports" }]
});
```